The Prisma plugin is an entry in the Claude plugin marketplace that integrates Prisma with Claude Code through MCP, the Model Context Protocol. Its scope is Postgres: the plugin covers database management, schema migrations, SQL queries and connection string management. The marketplace listing describes it as bringing natural language database management to Claude Code, meaning that a user describes a database task in ordinary words.